In a code review for a public library's catalog chatbot, the reviewer leaves a comment on the retry module: "These June dates look stale. Are they dead?" The module resends refused requests to another model, and it runs on Claude Platform on AWS, with a second deployment on Amazon Bedrock.

The headers enable fallback credit, the Messages API beta that lets a retry send the refusal's token and avoid paying to cache the conversation twice. Both June-dated headers are still listed options, with different reach. `fallback-credit-2026-06-01` is listed for every supported platform. `server-side-fallback-2026-06-01` is listed only for the Claude API, Claude Platform on AWS, Claude Models on Google Cloud (Anthropic managed) and Microsoft Foundry.

For the library, either June header is valid on Claude Platform on AWS, but only `fallback-credit-2026-06-01` is valid on Amazon Bedrock. The July-dated `fallback-credit-2026-07-01` also covers both deployments.